Will a streamed Claude request recover by itself if it breaks off midway? With the Claude API Rust SDK it will not, because the SDK doesn't retry a stream once that stream has started. This applies to requests made with `create_stream()`. When the cause is an API error in the middle of the stream, the application sees `anthropic::StreamError::Event` and can inspect it with `kind()`. Any second attempt is up to the application, which would open a new stream:

```rust
let mut stream = client.messages().create_stream(params).accumulate().await?;
```